Kwame, an infrastructure engineer, inherited a folder of shell scripts that call /v1/organizations/external_keys on Anthropic's API. Nobody remembers which script does what, and he wants one readable Python module instead.

The Anthropic Python SDK wraps that endpoint as `client.organization.external_keys`, which manages an organization's external keys. Three methods return an `ExternalKey`: `create(**params)` (POST /v1/organizations/external_keys), `retrieve(external_key_id)` (GET /v1/organizations/external_keys/{external_key_id}) and `update(external_key_id, **params)` (POST to that ID path). The `list(**params)` method sends GET /v1/organizations/external_keys and returns `SyncPageCursor[ExternalKey]`. The `delete(external_key_id)` method sends DELETE to the ID path and returns `ExternalKeyDeleteResponse`.

```python
# client is the SDK client; the params dicts hold request parameters
keys = client.organization.external_keys
created = keys.create(**create_params)
fetched = keys.retrieve(external_key_id)
changed = keys.update(external_key_id, **update_params)
page = keys.list(**list_params)
result = keys.delete(external_key_id)
```

Kwame maps each old script to one of these lines.